# Four mistaken beliefs about server-side fallback

Server-side fallback is a Claude API beta (`server-side-fallback-2026-07-01`), also in beta on Claude Models on Google Cloud (Anthropic managed). When a safety classifier refuses a request that includes `fallbacks`, the API tries another model. Each try is an attempt.

**"The client gets a refusal first and an answer second."** The caller receives one response for the request, even when the API went through several models to produce it. That response can still be a refusal: with `"default"` routing, a second refusal is final, and a refusal in an excluded category stops further tries.

**"One response means one price to look up."** Billing is defined for each attempt, not for the call as a whole. The response reports how the attempts were billed, so cost tracking reads from it.

**"Turning on streaming turns off fallback."** A streamed request can fall back too, with a different model taking over while the stream is in progress. The tool runner carries a warning here: it works with `fallbacks` without streaming, but a stream can fail after a fallback.

**"`max_tokens` caps everything in the stream."** Each attempt's `max_tokens` limits that attempt's own output only. When one model writes some text and another takes over, the stream's total can exceed the number that was set.

A related trap affects structured outputs. After a refusal partway through a stream, unfinished JSON can arrive before the `fallback` block, so a parser reads the last `text` block and not the concatenation of all of them.